**Trying to mount a Managed Agents session's workspace read-only on our self-hosted server. I searched the cluster for the session ID and got nothing. How are these volumes named?**

The naming pattern for a session's `/workspace` volume depends on how self-hosted Claude Managed Agents is deployed:

- On Kubernetes, the volume is `workspace-<sandbox-name>`.
- On Docker Compose, the volume is `<project>-ws-<session-id>`.

On Kubernetes, then, the part after `workspace-` is the sandbox's name, so look the volume up by that. The pattern built from the project name, `-ws-`, and the session ID belongs to Docker Compose. A session may also have no `/workspace` volume at all, in which case its files go away with its sandbox and there is nothing to mount.